**Q: I've run plenty of diligence processes but I'm still learning this plugin. If I type `/dd-prep` from Anthropic's private-equity plugin with nothing after it, my understanding is that Claude will ask me for what it needs. Have I got that right?**

That's right. The `/dd-prep` command, part of the private-equity plugin in Anthropic's anthropics/financial-services GitHub repository, covers both cases. When you provide details, Claude is told to use them. Without them, it is told to ask for three things: the company, the meeting type, and the topic focus. The meeting types that the command names are management presentation, expert call, and customer reference.

Topic focus is among the items Claude asks for, although the command's argument hint lists only `[company name] [meeting type]`.